A row of zeros was what Tomás saw. He builds accounting integrations, uses Claude Code on Amazon Bedrock, and had asked for a breakdown of how many tokens his tools consume. Every tool group came back as 0, and he began suspecting his AWS permissions.

The cause was his Claude Code version. The `/context` command measures each tool group by passing its tool schemas to the Amazon Bedrock count-tokens API. In releases earlier than v2.1.196, those schemas included fields that the count-tokens API doesn't accept. Amazon Bedrock rejected the request, and Claude Code displayed 0 tokens for all tool groups.

The remedy is to update Claude Code to v2.1.196 or later, then run `/context` again to see the per-group counts.